On Sunday evening, a seventh-grade math teacher needs tomorrow's lesson on two-step equations, and he also has older plans on his laptop that need revising. Claude for Teachers, Anthropic's free offering for US K-12 educators, supports both jobs: educators can create new lesson plans, or update existing files on their desktop using Cowork. Claude draws on Learning Commons for state standards and on materials from Illustrative Mathematics and OpenSciEd. Anthropic's example prompt shows the kind of request he could type: "Plan a 45-minute 7th grade math lesson on solving two-step equations. I teach from Illustrative Math and my students have mastered one-step equations. Create student materials that include a do-now, worked example, and exit ticket. Prepare a presentation I can give in class tomorrow."